**`match.claims` alongside `match.audience`**

`match.claims` is the object inside an Anthropic federation rule's `match` block that lists token claims to match. For an Azure Kubernetes Service (AKS) pod on Entra Workload Identity, it contains `oid`, the managed identity's object ID, and `tid`, the Microsoft Entra tenant ID. Beside it sits `audience`, which for v2.0 tokens is `<APP_ID>`, the client ID of the app registration representing the Claude API audience.

```json
"match": {
  "audience": "<APP_ID>",
  "claims": {
    "oid": "9f8e7d6c-1a2b-3c4d-5e6f-...",
    "tid": "<TENANT_ID>"
  }
}
```